**Q: For the inline bash in my Claude Code slash command, the only edge case worth testing is a shell command that fails, correct?**

Failure is only half of it. The plugin-dev command-development testing guide in anthropics/claude-plugins-official recommends two groups of edge cases for bash execution, the syntax in which an exclamation mark and backticks wrap a shell command inside the command file.

```markdown
# Commands that might fail
!`exit 1`
!`false`
!`command-that-does-not-exist`

# Commands with special output
!`echo ""`
!`cat /dev/null`
!`yes | head -n 1000000`
```

The first group covers commands that might fail, including one that does not exist. The second covers special output: the `echo` and `cat` lines are the empty cases, and the `yes` pipeline produces a very large result of 1000000 lines.